**Participation is configured channel by channel**

To have Claude wait for @-mentions in twenty Slack channels, write the value to each channel; their workspace has nowhere to keep it. The Claude Tag API, which is in beta and limited to Claude Enterprise organizations, answers `400` when a workspace receives a mode such as `{"type": "mention_only"}`. Reading the workspace shows `null` in that field every time, whatever its channels store. This channel-only setting is `reply_mode`, labeled **How Claude participates** in claude.ai.